Fatima builds a site for a cooking school. Setup already succeeds; now she has to get a student into the class and then find out who that student is and who else is attending.

In Client View, the full-page option of the Zoom Meeting SDK for Web, that is `ZoomMtg.join()` followed by two information calls, as the Zoom plugin's zoom-meeting-sdk-web skill shows. The `signature` comes from her backend auth endpoint, and `passWord` has a capital W.

```javascript
ZoomMtg.join({
  signature: signature,
  meetingNumber: '1234567890',
  userName: 'User Name',
  passWord: 'meeting-password',
  success: (res) => {
    ZoomMtg.getAttendeeslist({});
    ZoomMtg.getCurrentUser({
      success: (res) => console.log('Current user:', res.result.currentUser)
    });
  },
  error: (err) => { console.error('Join error:', err); }
});
```

Both `getAttendeeslist` and `getCurrentUser` run after joining, inside the `success` callback. The current user is found at `res.result.currentUser`.